# How a skill's versions appear in the Claude compliance activity feed

The Claude API endpoint `GET /v1/compliance/activities` lists compliance activities for the caller's tenant, and three of its activity types follow a skill through its versions.

A version begins with `claude_skill_version_created`. This activity says that a skill gained a new version and gives that version's number in `skill_version`. Its `scope` is "organization", "personal" or "unspecified", and it may also carry `skill_id`, `skill_name` and `owner_user_id`.

Creating a version is separate from serving it. The served version is the one that members get, and `claude_skill_served_version_updated` records an update to it. Three situations produce that activity: an administrator or the owner chose a version, a saved version became the served one, or an accepted library submission was published into the skill. The `trigger` field names the cause as "library_publish", "manual", "save" or "unspecified", and `scope` takes the same three values as on the creation activity. One exception matters when reconstructing history: a new version that is served the moment it is saved may show up only as `claude_skill_version_created`.

The number served after the update is in `to_skill_version`, and the optional `from_skill_version` holds the number served before. The two match when the version was already being served. When the skill had no served version, or the earlier number could not be read, `from_skill_version` is unset.

Finally, `claude_skill_downloaded` records a member explicitly downloading a skill's files to their device. Its optional `skill_version` tells which version was downloaded and is unset for an unversioned skill.

The creation and served-version activities are recorded under plugin activity types instead when the skill works as a plugin.